`cma-dispatcher` is the Kubernetes Deployment of the dispatcher, which manages sandboxes in self-hosted Claude Managed Agents. Before swapping a restored database in for the current one, scale it to zero, wait up to two minutes for its running pods to go away, and delete the sandbox pods. Repeat for each environment, putting that environment's namespace after `-n`:

```bash
kubectl -n cma scale deployment cma-dispatcher --replicas=0
kubectl -n cma wait --for=delete pod -l anthropic.com/role=dispatcher \
  --field-selector=status.phase=Running --timeout=2m
kubectl -n cma delete pod -l anthropic.com/role=sandbox
```